**Self-test: five scenarios with the advisor tool**

Every scenario involves the beta advisor tool (`advisor_20260301`) in the Claude Messages API, where an executor model asks a stronger advisor model for guidance mid-task.

**1. Is this Python definition valid?**

```python
tools = [{"type": "advisor_20260301", "name": "advisor",
          "model": "claude-opus-5-6", "max_tokens": 800}]
```

No. The smallest permitted value is 1024, so a value such as 2048 belongs there. Going above the advisor model's own output cap also fails, with a 400 error.

**2. A latency target must never be broken by long advice. Is a prompt request enough?**
No, use `max_tokens` on the tool definition, the hard ceiling. A prompt request fits a different goal, nudging the advisor toward brevity with no danger of a mid-thought cut. Both can be active at once.

**3. Advice should stay within 150 words. What number goes in the prompt?**
About 120. The advisor can exceed a requested limit, so ask for roughly 80 percent of the real one. The framework can prefix that line a single time and leave it.

**4. The tool has no `max_tokens`. Will a truncation marker ever appear?**
No. Both signals, `stop_reason: "max_tokens"` on the result block and the appended text such as `[Advisor output truncated at max_tokens=2048.]`, require a cap on the tool definition. The executor receives that text in its context, and the client also sees it with a plaintext `advisor_result`.

**5. After counting calls up to its conversation budget, a client removes the tool from `tools` and receives a 400. Should it delete old `advisor_tool_result` blocks?**
Those blocks can stay. Removing the tool can return this error when earlier thinking blocks are sent back, and setting `prefix_mismatch_behavior` to `"drop_block"` avoids it.